**`inferenceBedrockProfile`**

`inferenceBedrockProfile` selects the AWS named profile that Claude Desktop on 3P, the third-party inference deployment of Claude Desktop, uses for inference credentials. The key takes a string, appears under the label **AWS profile name**, and has been available since version 1.2581.0. It has no effect with the Bedrock Mantle provider. Mantle reuses the `inferenceBedrock*` key names but has no named-profile support, so it ignores this one.